The `inference_geo` field inside the `usage` object of a Claude Messages API response reports where inference actually ran for that request. It appears next to the token counts, as in this response to a request served from US-based infrastructure:

```json
{
  "usage": {
    "input_tokens": 25,
    "output_tokens": 150,
    "inference_geo": "us"
  }
}
```

With the Anthropic Python SDK, the value is available as `response.usage.inference_geo`. The request parameter of the same name, which chooses the geography, is supported on Claude 4.6 and later models.